**Session threads in Claude Managed Agents**

A session thread is where one agent works inside a multiagent session in Claude Managed Agents, which is in beta under the header `managed-agents-2026-04-01`. In multiagent orchestration, one agent coordinates with other agents to finish complex work, and every agent's thread carries its own event stream. A developer can list the threads of a session, read the events in each one, interrupt a thread, or archive it. Tool permissions can also be handled across threads.